**Where does "Make visuals look better." go for Claude Opus 5.6, and what does it cost me?**

Put it in the `user` message that asks for the visual work, such as an artifact, a webpage, or a 3D scene. Claude Opus 5.6 keeps that kind of work simple unless it is asked for more, and the short line is the request for more:

```text
Build a landing page for a neighborhood bakery. Make visuals look better.
```

The line improved most visuals, with illustrations and graphics benefiting especially. You pay in tokens and time. Requests with it used about 15–40 percent more output tokens and took considerably longer to finish, so add it to the requests where you want the more polished result.